Getting from an idea to a working WordPress site is the purpose of a guided site builder that is available to people working with Claude. An idea is the starting point, and the listing gives a working site as the result. This builder comes as part of Build with WordPress, a plugin listed in the Claude plugin marketplace on claude.com.